**MCPToolset under `mcp-client-2025-11-20`**

An MCPToolset is an object of type `mcp_toolset` placed in the `tools` array of a Messages API request. In the `mcp-client-2025-11-20` beta version of Claude's MCP connector, it holds the tool configuration for a remote Model Context Protocol server, which no longer goes in the server definition. The design supports allowlisting, denylisting and per-tool configuration. A toolset with neither `default_config` nor `configs` enables all of the server's tools.

```json
{
  "mcp_servers": [
    {
      "type": "url",
      "url": "https://mcp.example.com/sse",
      "name": "example-mcp",
      "authorization_token": "YOUR_TOKEN"
    }
  ],
  "tools": [
    { "type": "mcp_toolset", "mcp_server_name": "example-mcp" }
  ]
}
```